**Q: I write Go and just started using Claude Code. I saw something called gopls-lsp in Anthropic's plugin repo. What does it actually do?**

gopls-lsp is a plugin that gives Claude Code a Go language server. Its README describes it as a "Go language server for Claude Code, providing code intelligence, refactoring, and analysis." The server behind it is gopls, whose code is kept in the golang/tools repository on GitHub.

The plugin lives in Anthropic's `claude-plugins-official` repository, in the `plugins/gopls-lsp` folder. The `/plugins` directory there holds the internal plugins that Anthropic develops and maintains, so gopls-lsp is one of Anthropic's own rather than a third-party entry. For Go work in Claude Code, the three things it offers are analysis, refactoring and code intelligence.